An administrator at a travel-itinerary company signed in with `ant auth login --profile admin --admin` and exported the token to `ANTHROPIC_AUTH_TOKEN`. Her calls still go out under her ordinary API key, which her shell startup file sets.

The key wins. As long as `ANTHROPIC_API_KEY` has a value, both the SDK and `ant`, the Claude API's command-line tool, authenticate with it and pass over the token. She removes the variable in the shell she keeps for administration:

```bash
unset ANTHROPIC_API_KEY
export ANTHROPIC_AUTH_TOKEN=$(ant auth print-credentials \
  --profile admin --access-token)
```

From then on, every call that the SDK or the CLI makes in this shell carries the exported token. The active profile, meaning the stored sign-in that `ant` uses when a command names none, doesn't change that: activating another one still leaves this shell sending the token.